**Q: This is my first time handling meeting audio. I assumed that the raw audio from the Zoom Meeting SDK on Windows arrives compressed and I'd have to decompress it. Is that how it works?**

It arrives uncompressed. According to the Windows Meeting SDK reference in the partner-built Zoom plugin (Anthropic's knowledge-work-plugins repository), the format is PCM, described as raw and uncompressed. The bit depth is 16-bit and the byte order is little-endian. Audio comes as mono (1 channel) or stereo (2 channels).

The sample rate is given as 32000 Hz, but that figure is marked as typical. To see what a given buffer holds, `AudioRawData` has `GetSampleRate()`, which returns the rate in Hz, and `GetChannelNum()`, which returns the number of channels.